Which columns does an upload log need? A developer at a food distributor is designing a table to record what staff attach on claude.ai, and she wants to know what her server will receive.

With file checks (beta, for Claude Enterprise organizations, with some excluded), each checked upload produces a request to her AI security server called a file frame. It carries:

* the file's metadata and sensitivity labels
* the file's content, only if **Send file content** is on
* the member's ID, email address and group names, each when available
* the app that the member used
* the conversation ID, if the app sends one

Several of these are conditional, so the columns for member ID, email address, group names and conversation ID should accept empty values. Any rule that reads the document itself depends on turning on **Send file content**.